**Q: Multi-line RFQ, want some parts and not others. How is that recorded in customer-inquiry-intake?**

Line by line, then rolled up. In the customer-inquiry-intake skill of Anthropic's Claude for Manufacturing plugin, each line of the RFQ gets its own `line_recommendation` in the intake form. The inquiry as a whole is then recommended as `bid`, `no_bid` or `partial`. Each entry in `would_change_recommendation`, which lists what would alter the recommendation, names the line it moves. A call such as "No-bid line 1" must live in those fields and never only in prose, because `quote-build`, the skill that does the costing, reads the fields to decide which lines to quote.